**Q: When Claude Code heads in the wrong direction halfway through a task, I keep sending little corrections until it's back on track. That's the right approach, isn't it?**

The Claude Code team at Anthropic recommends a different move. The moment something goes sideways, switch back to plan mode and re-plan, rather than course-correcting mid-stream. Plan mode is the mode for working out a plan before Claude executes, and **Shift+Tab** cycles into it. Don't wait through several rounds of nudging first; the advice is to go back right away. From there the usual flow applies again: refine the plan, switch to auto-accept edits, and let Claude execute.